"Stop when a batch is smaller than requested" is the rule in a call center's hand-written HTTP client, which counts the agents on each Claude Enterprise team. Turnover is high, and the counts come out too low.

The rule is wrong for this Admin API endpoint. `GET /v1/organizations/rbac_groups/{rbac_group_id}/members`, which lists a group's members, returns only people who are current members of the enterprise's organizations. As a result, a request with a `limit` of 100 might return fewer than 100 entries even though more pages follow. A short page says nothing about whether the list is over.

The reliable signal is the response's `has_more` field: the client keeps fetching while it is `true` and stops once it is `false`. The response also carries `next_page`. The call needs an Enterprise Admin API key with the `read:rbac_groups` scope, and groups exist for Claude Enterprise organizations only.